The Claude Science desktop app for Windows, in versions through 0.1.60, was signed with an earlier certificate than the one used from version 0.1.61. Those older versions remain validly signed in the eyes of Windows after that certificate expires. The reason is that each signature carries a trusted timestamp. This concerns the standalone app, which has closed; access ended on December 16, 2026 (January 8, 2027 for Enterprise), and Claude Science is now in Claude.